Asked when glass is collected on Elm Street, a city's Claude-powered waste-collection assistant searches its notes twice, finds nothing, and offers a likely-sounding weekday. The eval marks it wrong. The developer checks the notes that she has been tuning and confirms that the glass schedule was never written down.

When the Claude API hill-climbing workflow (`/claude-api hillclimb`) sorts a stalled loop's remaining failures by root cause, this case goes in the bucket named "artifact gap". The artifact is whatever is being tuned, here the notes. The tell has two parts: the model never had the fact it needed, and the transcript shows it guessing or searching. Filling missing content is exactly what the ordinary analyze, apply and run loop is built to do, so for this bucket the instruction is to keep going. She adds the schedule in another content round and runs the eval again.